**I assumed the Semgrep plugin gives Claude its security guidance once, when I open a Claude Code session, and that's the end of it. Is that how it works?**

No, it happens more often than that. The Semgrep plugin for Claude Code injects secure coding defaults at two points: when the session starts, and again with each prompt you send. These defaults are guidance for Claude on writing secure code, and their stated purpose is that Claude follows security best practices by default. So in a long session, the tenth prompt carries the guidance just as the first one did. This step is separate from the plugin's scanning, which runs after files are written or edited.